The first run of a dynamic workflow (beta) changes which releases can use a self-hosted Claude Managed Agents database. A run is the server's background execution of an agent-written script that starts many agents. After one run, successful or failed, releases that predate dynamic workflows can't start on that database. Rolling back to one of them requires restoring a backup from before the run, which loses later changes. Turning dynamic workflows off prevents a first run.